`contact_center:delete:queue_supervisor:admin` appears three times in the Queues table of the Zoom plugin's granular OAuth scopes reference for Zoom Contact Center. It is listed for "Unassign a queue supervisor", and also for "Assign queue supervisors" and "List queue supervisors". That table shows no write or read scope for the `queue_supervisor` resource, so the delete-action scope is the one recorded for all three endpoints.